Tunde manages a touring three-piece band, and his travel questions come in different shapes. In spring he weighs train against van for a single leg. Later he strings together nine venues. On tour, a cancelled bus can force a choice from a station platform. He wonders whether one tool suits all three moments.

The Rome2Rio listing in the Claude marketplace names these same uses for its plugin: "comparing transport modes, mapping a complex itinerary, or making on-the-go decisions". Weighing train against van is a comparison of modes, the nine-venue run is a complex itinerary, and the cancelled bus calls for a decision on the go. In each case, the listing says, Rome2Rio makes it easy to understand the options and choose the best way to get there. Tunde can add the plugin from its marketplace page with the "Add to Claude" button.